The Zoom plugin's Contact Center reference, "Forum-Derived Top Questions (Contact Center)", recommends reconciliation logic for Zoom Contact Center integrations. Its answer pattern for event gaps and state-change confusion ends with the line: "Add reconciliation logic instead of assuming every state transition emits one event." The advice sits alongside checks on listeners, event coverage and webhook delivery.